**Is brevo-account-audit just a check on sender authentication? That's what I assumed from the name.**

No, its scope is wider. In the Brevo Skills – Automations.app plugin on the Claude marketplace, brevo-account-audit is described as auditing both Brevo settings and aggregate reports. The purpose of the audit is to prioritize fixes, and sender authentication is only one of five areas it looks at. The other four are consent, campaigns, automation and transactional email. Someone with problems in several of these parts of a Brevo account would use the skill to work out which fixes should come first.